**How to plan an organization admin tool on the Anthropic Go SDK**

These steps match common admin screens to the `anthropic-sdk-go` release that introduced what they rely on.

1. **Label roles with `display_name`.** Version 1.79.0 (2026-10-07) added `display_name` to role-based access control (RBAC) roles and deprecated `name`, so avoid building on `name`.
2. **Call the generally available methods.** GA methods for analytics, spend limits and RBAC arrived in 2.5.0 (2026-11-02).
3. **Add a telemetry screen with a test button.** Release 1.81.0 (2026-10-14) put telemetry destinations in the Admin API together with an endpoint for testing a destination.
4. **Let admins change workspace rate limits.** The Admin API gained workspace rate-limit updates in 1.83.0 (2026-10-20). For lookups, 2.6.0 (2026-11-04) added an `ids` filter to list workspaces.
5. **Offer a sign-out action.** Support for signing organization members out everywhere came in 2.7.0 (2026-11-05).
6. **Build the User Profiles view.** User Profiles became generally available in 1.83.0. Enforcement status, enforcement actions and a matching filter were added in 2.1.0 (2026-10-21), and 2.4.0 (2026-10-26) added `user_profile_id` to External Keys and Workspaces.
7. **Subscribe to profile changes.** Org webhook endpoints and user profile enforcement events shipped in 1.84.0 (2026-10-20). Version 2.8.0 (2026-11-09) added the `user_profile.program_status_updated` event, which organization webhook endpoints accept.

A tool with all seven steps needs 2.8.0 or later. One that stops at roles, telemetry destinations and rate limits finds `display_name`, the test endpoint and rate-limit updates within 1.83.0.